When a member of a Claude organization deletes a project by hand, or when enterprise retention settings remove messages or files, the deletion affects later exports. Any message, file, or project deleted in either way will be missing from an export that starts afterward. Primary Owners on Team and Enterprise plans should therefore not treat the organization data export as a way to recover deleted items.